`MAX_LONG_EDGE` and `MAX_PIXELS` are the two image-limit constants in the quick-reference code of Anthropic's May 13, 2026 article "Best practices for computer and browser use with Claude." The first caps the longer side of a screenshot and the second caps its total pixel count. As written, the code uses the Claude 4.6 family values of 1568 pixels and 1.15 megapixels, and its comments give 2576 pixels and 3.75 megapixels for Claude Opus 4.7.

```python
# 1568 for 4.6 family, 2576 for Opus 4.7
MAX_LONG_EDGE = 1568

# 1.15MP for 4.6 family, 3.75MP for Opus 4.7
MAX_PIXELS = 1_150_000
```